The Messages API, which sends a conversation to Claude and returns the reply, lists multilingual support as "always on." A normal request can therefore work in another language with nothing to enable. For production use, state the target language in the system prompt, as in this Python SDK call:

```python
import anthropic

client = anthropic.Anthropic()

message = client.messages.create(
    model="claude-opus-5-6",
    max_tokens=1024,
    system="Always respond in Italian, regardless of the language the user writes in.",
    messages=[{"role": "user", "content": "Where can I find my invoices?"}],
)

print(message.content)
```